A harness that rewrites earlier turns may run cleanly on Claude Haiku 4.5 and start failing once it moves to Claude Haiku 5.5. The symptom takes one of three forms: a 400 when `prefix_mismatch_behavior` is `"error"`, a `prefix_binding_mismatch` drop when it is `"drop_block"`, or a `thinking_mismatch_allowed` entry when nothing is set. Each means that content preceding a replayed thinking block was edited. The mechanism is the Claude API's prefix check for preserved thinking, which Claude Haiku 5.5 applies and Claude Haiku 4.5 never did.